# How to Run the Common Room Watchlist on a Schedule

The watchlist skill in the partner-built Common Room plugin answers one-off requests such as "anything new on my accounts this week" or "what should I work on today", and it also suits a recurring run, for example every Monday morning. These steps set one up.

1. **Start the skill once by hand.** A phrase such as "watch these accounts" or "track my champions" triggers it, as do "what changed on my accounts" and "which of our champions changed jobs".

2. **Approve saving the list.** When filters define the watchlist, the skill offers to save it as a segment with commonroom_create_segment, and it does so only with the seller's approval. A saved segment stays current, and later runs start from it. Where a saved watchlist segment already exists, the skill reuses it.

3. **Write the window into the scheduled task's prompt.** Nothing records when the last run happened. The default window is the last 7 days unless the seller gives a start date, so the prompt should name a period that matches how often the task runs, such as "since last Monday" or "the last 7 days". The skill states the window in its heading.

4. **Read the counts in each report.** Every query adds `"recordCount"` to its properties to get the total, but it fetches no more than the top 50 rows. Those rows are sorted by lead score, because the Organization object can't sort by date; with no score available, the skill says that the rows aren't ranked.

5. **Narrow the list if rows are left out.** When more than 50 rows match, the skill reports how many were omitted and offers to reduce the watchlist to one segment or to only the accounts that the seller owns.